**Q: My agents only edit files and run local scripts, with no downloads at all. What sandbox network setting fits that in self-hosted Claude Managed Agents on Kubernetes?**

Use `closed`, which is also the default for `egress.mode` in `cma-values.yaml`, the values file for the sandboxes chart. A `closed` sandbox, meaning the pod where the agent's shell and file tools run, can reach your servers and the dispatcher that assigns pods to sessions. It gets no DNS server, so `pip install` and `curl` to a website both fail. Confirm that nothing your agents run depends on those. Without DNS, the sandbox also needs your server's IP address, which you list under `egress.closed.hosts`. Data can still leave a `closed` sandbox, for example through code that brings its own key for your server.